Kenji, a freelance developer sending his first patch, hits two compiler complaints. One concerns a leftover variable from debugging. The other appears when he reads the pull request details off a context object.

Both come from how the claude-code-action codebase, home of Claude Code Action, uses TypeScript. The project is strict: `noUnusedLocals` and `noUnusedParameters` are enabled, so typecheck fails on unused variables. Kenji removes the leftover variable and reruns the check:

```bash
bun run typecheck       # TypeScript type checking
```

The second complaint involves `GitHubContext`, which is a discriminated union, meaning a type that can be one of several shapes. Fields such as `context.issue` and `context.pullRequest` are entity-specific. Code must call `isEntityContext(context)` before accessing them, so Kenji adds that call ahead of the line that reads `context.pullRequest`.